A local clone of the Claude for commerce repository gives you runnable shopping and merchant agents, and it also serves as the reference for tooling that builds the same design against your systems. That tooling has ten parts: four commands that cover the path from nothing to a tested agent, and six skills on topics such as prompt caching and evals. Together they make up the Claude Code plugin that ships with the open-source blueprint.